A strategy analyst at a retail chain receives an AI-written memo recommending two store closures. It reads smoothly, and he is unsure what to check before forwarding it.

Deloitte grades a model's business analysis with three questions he can reuse:

- Are the calculations right?
- Is it clear what the evidence shows and what the model assumed?
- Does the analysis support the recommendation?

Together these form Deloitte's quality standard for that kind of work. According to Anthropic's article "How to evaluate new models: four best practices from six teams," Claude Opus 5.5 met the standard at low effort on many of the tasks Deloitte tested. Effort is the setting for how much a model reasons, checks and explores before answering. The result covered many tasks, not necessarily all, and Deloitte reruns its evaluation for each new type of work.